Hoping to shrink its bill, a meal-kit company keeps lowering the length ceiling on the agent that sorts app bug reports. The prompt, meanwhile, still asks for a multi-part write-up.

The final-answer format stated in the prompt is itself a cost lever on the Claude API. Anthropic ran a 20-issue triage job on Claude Sonnet 5 in August 2026, with prompt caching on, under three closing instructions. A one-line answer cost about $0.49 per run and a two-line answer about $0.57. A memo with six sections cost 2.8 times the one-line answer.

No response reached its `max_tokens` cap, the limit on output length, which was 700 for the short formats and 3,000 for the memo. Truncation therefore played no part in the difference. The company can rewrite its last instruction to request the shortest format that its staff need.